A literature-review product is moving from direct model calls to Managed Agents on the Claude API. The team copies over its list of models whose requests can be stopped by a safety check, assuming that it still holds.

The list for classifier refusals in Managed Agents, where their status is beta, is shorter than the one for the Messages API. It has nine models: Claude Fable 5.2, Claude Fable 5.1, Claude Fable 5, Claude Opus 5.6, Claude Opus 5.5, Claude Opus 5, Claude Sonnet 5.6, Claude Sonnet 5.5 and Claude Haiku 5.5. No Claude Mythos model appears on it, although the Messages API list on the Claude API includes three. With any of the nine, a refusal ends the agent's turn and leaves the session idle. The team's code should mark the turn as refused when the idle event's `stop_reason` or `stop_details` has the type `refusal`.